**Connecting Claude Code to a PostHog account**

Before Claude Code can answer questions about PostHog data, a plugin has to be installed and the user has to sign in. Signing in happens via OAuth, started with the `/mcp` command, and it follows installation. Installation itself is a single command, `claude plugin install posthog`, which adds the PostHog plugin listed in the Claude plugin marketplace on claude.com.